**`fetch_data_room.py`**

`fetch_data_room.py` downloads the corpus for the knowledge-wiki quickstart in anthropics/claude-quickstarts and needs a network connection. Its `--tier` option picks the document set, such as the default `core`:

```bash
python3 fetch_data_room.py --tier=core
```

Afterwards `data_room/docs/` holds one `.txt` file per document in that tier. The folder must be emptied before a different tier is fetched, since the build reads whatever the folder contains and the script stops when it finds files from another tier there.